**Timing limits in device-code bootstrap mode**

Device-code mode, in which a Claude Desktop bootstrap server also serves as the authorization server through an RFC 8628 grant, has three timing rules that the server has to work within. The app keeps the polling interval for `token_endpoint` between 1 and 30 seconds. The grant times out after 5 minutes. The token lifetime that the server returns is limited by the app to a range of 5 minutes to 30 days.